Logging Claude API requests from a .NET service is something you implement yourself, because no built-in setting of the Anthropic C# SDK enables it. The work has two steps. First, write the logging logic as a middleware using `Handler.Create()`. Second, at the point where the client is created, put that middleware in the client's `Handlers`.